Prompt length, output length, and thinking effort all affect how long a Claude response actually takes. A developer who needs quicker answers has matching options: select a suitable model such as Claude Haiku 5.5, set a fitting level for the `effort` parameter that steers thinking depth, shape the prompt, and stream the output. Anthropic collects these techniques in its guide titled Reduce latency.